**Chatty question, sorry: I keep seeing "refresh" and "sign-in connection" mentioned for Sign in with Claude. Does refreshing pop the user back over to Claude's page? And can it be switched off?**

The user goes nowhere. In Sign in with Claude, which is in beta, a refresh hands your app a new ID token without another trip to Claude. Your app does this with a refresh token, which it receives only after you turn on **Offline access** and request the `offline_access` scope.

It can be ended from either side. The refresh token belongs to a sign-in connection, and both you as the developer and the user are able to end that connection. Don't design your app as though it alone controls how long the token stays usable.